Priya maintains a document-review tool whose customers reach Claude through different clouds. To estimate request size, she divides the character count by a fixed number, and she doesn't trust the result.

Claude's Token Count API replaces that guess. It counts the tokens in a Message, including tools, images and documents, without creating the Message, and returns `input_tokens`, the total across the messages, system prompt and tools.

Besides api.anthropic.com, Amazon Bedrock and Claude Platform on AWS, she can call it through three other routes, each with its own URL and authentication:

- Google Cloud (Anthropic managed): host `claude.googleapis.com`, bearer token from `gcloud auth application-default print-access-token`.
- Microsoft Foundry: host `$ANTHROPIC_FOUNDRY_RESOURCE.services.ai.azure.com`, `api-key` header.
- Google Cloud (Google managed): host `aiplatform.googleapis.com`, the same gcloud bearer token.

Priya's tool therefore stores a URL and a credential type for each customer's platform.